# Server-Side Fallbacks in the Claude API's Beta Messages API

A request to `POST /v1/messages` names the model that should write the next message, and that model can decline for policy reasons. The beta Messages API offers an opt-in response to this case. The `fallbacks` parameter, typed `BetaFallbacksParam`, has the server retry the request on one or more substitute models.

The parameter takes one of two values. The first is an array of `BetaFallbackParam` entries, each naming a substitute model. The server tries the entries in order, so the second entry is tried if the first one also declines, and the same rule continues down the list. The second value is the string `"default"`, which asks for the default fallback configuration that the server defines for the requested model.

Support varies by model, and the two values behave differently where it is missing. A list of fallback models sent to a model that doesn't support fallbacks returns a 400 error. With `"default"`, the request runs on the requested model alone, which means a declined request stays declined.

Four object types describe fallback activity. `BetaFallbackInfo`, which has a `model` field, identifies one hop of a fallback transition, and `BetaFallbackInfoParam` has the same purpose. `BetaFallbackRefusalTrigger` indicates that the `from` model declined for policy reasons. `BetaFallbackCreditUsage` gives the outcome of the `fallback_credit_token` presented on the request.